A before-and-after comparison is one way to present a team's productivity with Claude Code. Commits per week, review cycles, merge time and pull request (PR) size in lines of code can each be set side by side with a percentage change, while average feature implementation time in days is charted without one. The two periods are labeled "Before Claude" and "After Claude", and the values are illustrative. This comparison belongs to the sample Claude Code Productivity Report, `sample-report-output.md`, in Anthropic's `claude-code-monitoring-guide` repository.